Claude Models on Google Cloud comes in two forms, and they follow different retirement schedules. The Anthropic managed form is an Anthropic-operated platform, like the Claude API, Claude Platform on AWS and Microsoft Foundry, so Anthropic's published dates apply to it. If one of those four has its own date for a model, Anthropic gives that date with the platform's name. The Google managed form is partner-operated, as is Amazon Bedrock. Partner-operated platforms set their own retirement schedules, so a model's lifecycle status and dates can differ there.